**Who approves a plugin publish request in Claude, and where**

A person who submits a plugin for publication to a Claude Team or Enterprise organization can't approve or deny that same submission, so another reviewer has to handle it. Eligible reviewers are Owners and Primary Owners, plus, on Enterprise only, members with a custom role that includes managing the organization's libraries. They find the waiting submissions in **Organization settings**, under **Requests**.